At a sleep clinic, overnight study notes are to be condensed by Claude in Microsoft Foundry. The notes are protected health information (PHI), and the developer, whose usual contact is the clinic's Microsoft seller, wonders whom to ask to prepare the Azure subscription and where the rules are written down.

What the clinic needs is the HIPAA configuration, which is enabled on the Azure subscription as one requirement of HIPAA readiness, Anthropic's arrangement for PHI. The request for it goes through the Anthropic account team. Requirements and covered features are in the HIPAA Implementation Guide at https://trust.anthropic.com/resources.

The configuration isn't sufficient alone. The clinic also needs a Business Associate Agreement (BAA) with Anthropic and, if its deployment is hosted on Azure, a BAA with Microsoft. Claude Code through Foundry isn't covered, and other exclusions should be checked before PHI is sent.